KiYoung Choi, Anthropic's Representative Director of Korea, spoke about the Claude Partner Network reseller program at its announcement. "Companies in Korea are moving quickly from testing AI to putting it to work across their businesses," Choi said, adding that the program gives reseller partners "the training and support to help more organizations in Korea adopt Claude with confidence."